**String fields that can gain values**

Error codes, scan fields, component types, `reach`, and a marketplace's `source` are examples of string values in the Claude Enterprise Plugins API, and any such value might gain new members at any time. The values known today are therefore not a complete list. A client that meets an unfamiliar one treats it like any unknown string and continues instead of failing.